`system.message` is an event type accepted in the `initial_events` of a Claude Managed Agents scheduled deployment (beta). A session's own `initial_events` does not accept it, so the two lists differ on this point despite sharing a name. A deployment that includes it still needs at least one starting event, either a `user.message` or a `user.define_outcome`.